A rate of $8 for each million input tokens and $40 for each million output tokens buys the top of the current Claude Platform range in capability. At those prices, one million tokens in and one million tokens out comes to $48. The model is meant for hard reasoning problems and for agents working over a long horizon. It is Claude Fable 5.2, requested as `claude-fable-5-2`. Organizations on zero data retention are advised to look at the data retention requirements first.